**Q: The dotted map in the Claude Security full-screen view looks neat, but I can't read it. What do the dots and symbols mean?**

In `claude-security --tui`, the map draws your code as dots. Every file is a tile, and longer files get larger tiles. In a very large repository, a tile stands for a folder.

- Faint dots are code that no agent has read.
- Orange dots are lines an agent is reading now.
- Strong dots are lines an agent has already read.
- Blue dots are files an agent is searching now.
- `✻` marks an agent.
- `◆` marks a lead, a place in the code reported by a researcher agent.
- A ring or a label with an ID marks a candidate, which verifier agents vote on.